**Summarizing a conversation at a moment you choose**

Sometimes the right time to condense a Claude API conversation is known to the application, not determined by a token count. An agent that has just finished one task might want its history summarized before starting the next, even though no threshold has been crossed. For that case the developer can ask for the summary personally instead of relying on a trigger. This is the on-demand form of compaction, which is in beta.